Suppose an application on Amazon Bedrock needs Claude's server-side web search tool, which Bedrock doesn't support. The developer can either use the first-party Claude API, where web search is GA, or design the task another way. Those two options apply to any feature that a platform lacks. To find such gaps before the code is written, a developer targeting Bedrock, Google Cloud Vertex AI, Microsoft Foundry or Claude Platform on AWS starts with a feature-by-feature platform availability check.